A coordinating agent in Claude Managed Agents (beta) has two basic needs when working with its team: finding out who is on the roster, and handing a member an assignment or a message. In a multiagent session the platform covers each need with a tool delivered to the coordinator's thread. Viewing the roster is done through `list_agents`, while tasking or messaging a member goes through `send_to_agent`. The coordinator decides for itself when to call them.